**On call, 403 from the Claude Compliance API asking for `read:compliance_user_data`. What do I check first?**

Check the key's prefix, because it points to one of two common causes:

- `sk-ant-api01-...` is a Compliance Access Key, and this one was created without `read:compliance_user_data`. Its scopes are immutable, so a new key is needed.
- `sk-ant-admin01-...` is a Console Admin API key. One created on the Admin keys page in the Claude Console can't hold that scope at all.

The same `permission_error` appears on the chats, messages, files, artifacts, projects, sessions, organization users, user preferences, and group-members endpoints. Its `Needed one of:` list also shows `read:org_audit`, a read-only audit scope that covers every Compliance API read endpoint.